**Five mistaken assumptions about Managed Agents sessions, corrected**

A session in Claude Managed Agents is a running agent instance inside an environment. Each belief below sounds reasonable and is wrong.

**"I can attach a vault later with an update."** `vault_ids`, the references to MCP credentials, is create-only, and an update request that sets it is rejected. An update can override `title`, `metadata` and the session-local `agent.tools` and `agent.mcp_servers`. The `budget` spend cap can only be changed or removed.

**"`metadata` can hold as many labels as I like."** The field stores key-value pairs that you provide, up to a maximum of 8 keys.

**"`agent.thinking` events contain the reasoning."** Extended thinking is on by default in these sessions, but the events report only that thinking is in progress. No thinking content comes with them.

**"The two `active_seconds` fields are duplicates."** They follow different rules. `stats.active_seconds` adds up the time of each thread. `usage.active_seconds` measures the time during which one or more threads were running, so a period when threads overlap counts once. With concurrent threads, the two numbers differ, and that is expected.

**"`default` works as the workspace in any Console trace link."** The Anthropic Console shows a session's trace at `https://platform.claude.com/workspaces/{workspace}/agents/sessions/{session_id}`. If the link says `default` while the session lives in a different workspace, the result is a "Session not found" page. Its "Search workspaces" button will find the session, but the Console does not redirect on its own.